**Where does the code for a custom tool live in Claude Managed Agents? I can't find anywhere to upload my inventory lookup function.**

There's nothing to upload, because custom tools are client-side. Your application executes them, and Anthropic never does. The agent's definition only describes the tool, with a name, a description and an `input_schema`. When the agent wants a stock count, the session emits an `agent.custom_tool_use` event that holds the tool's inputs. Your code reads the event's `evaluated_permission`, runs the lookup if the call is allowed, and returns the output in a `user.custom_tool_result` event. The prebuilt tools in `agent_toolset_20260401` are different: in a `cloud` environment, Anthropic runs those on the session's container.